The shift from tools that assist developers to agentic systems that act for them was the point behind a comment that a coding agent was pushing the boundaries of 'coding' in 2025. The agent was Bito Wingman and the speaker was Bito CEO Amar Goel, who described both the innovation of Anthropic and the accessibility of its platform as crucial to Bito's mission of redefining developer productivity.